**Owning every step of the agent**

Engineers at a greenhouse automation company want Claude to adjust irrigation schedules, but their own code must decide what happens between one model call and the next. They have custom valve controls, their own servers and firm opinions about when to stop and check a sensor.

Of the three paths for building with Claude, the Messages API suits them, because it leaves the developer with the most control. The team writes the agent loop itself, meaning the code that calls Claude, carries out tool requests and decides whether to continue. The team also runs its own tools and infrastructure.

That control comes with the implementation work. By comparison, the Claude Agent SDK provides the loop and tool execution in a process the developer operates, and Claude Managed Agents has Anthropic host the loop, tool execution and runtime.